# Plans and permissions in Claude Science

Claude Science adds plugins and interactive viewers to Claude, and in a chat Claude writes and runs code to analyze your data. Two mechanisms shape how much say you have while that work happens: the plan and the permission setting.

## The plan

A plan is something Claude may put in front of you before it begins. Two situations can prompt one. The first is long work ahead. The second is a decision that belongs to you rather than to Claude. The word "may" matters here, because a plan doesn't necessarily appear in every such case.

You can also take the initiative. Ask Claude for a plan first and you see it before the work starts. Ask Claude to skip the plan if you don't want one.

A plan on screen leaves you three responses:

1. Approve it, which lets Claude start.
2. Tell Claude what to change.
3. Edit the plan yourself.

## The permission setting

The permission setting answers a different question: how independently Claude works. It sits in the message box and has two options, **Auto** and **Manual**. Where a plan deals with a piece of work before it begins, the permission setting covers the whole conversation, and you can change it at any time.

A researcher about to hand Claude a lengthy analysis can use both, requesting a plan to agree on the approach and choosing a permission setting for the conversation.